A university with three campuses keeps three accounts in a timetabling product. The vendor gave each account an identifier for agent sign-in, but its code falls back to the customer's first account whenever the identifier is missing, and otherwise looks it up across all customers.

With workload authorization grants from Claude Managed Agents (beta, by request), the JWTs that agents exchange for access tokens, that identifier is `aud_tenant`: a value such as `acme-prod` that the vendor assigns and the customer sets. An authorization server that uses `aud_tenant` follows three rules:

1. Reject any grant that doesn't include it, with no fallback account.
2. Confirm that the account it identifies belongs to the customer identified by `iss`, the customer's issuer URL.
3. Issue the access token for that account.